**The "not too lenient" check**

"Not too lenient" is the eval check aimed at test-based graders, which score a Claude application's output by running tests on it. It asks whether the tests are thorough enough to catch wrong answers. To find out, the eval's builder writes an answer that is deliberately wrong but looks plausible, submits it to the tests and confirms that it fails. A pass shows that the tests are too thin and that incorrect model outputs could be scored as correct.